Deciding who an organization-owned Plugin is for, whether across the entire organization or for one RBAC Group, means setting its installation setting. The same call also changes a setting that is already in place. In the organization Plugins API on the Claude platform, this is done with a POST to the path below, an endpoint named Set Plugin Installation Setting.

```
POST /v1/organizations/plugins/{plugin_id}/installation_settings/{target}
```